# Design Note: One Environment for Every Claude Platform on AWS Client

**Context.** Our tools call Claude from Ruby, PHP, Rust and the shell. We need AWS-native IAM and billing along with full Anthropic API parity, which is the case that Claude Platform on AWS serves. Amazon Bedrock remains available beside it and would be the choice if we needed Bedrock's own ecosystem, which we don't.

**Decision.** The AWS region and the Claude workspace ID are supplied through `AWS_REGION` and `ANTHROPIC_AWS_WORKSPACE_ID`, so that client code holds neither value.

**Ruby jobs.** After `gem install anthropic aws-sdk-core`, they call `Anthropic::AWSClient.new` with no arguments. The explicit alternative, `Anthropic::AWSClient.new(aws_region: "...", workspace_id: "...")`, is kept for scripts that need their own values. Reviewers should watch the capitalization, since `AwsClient` produces a `NameError`.

**PHP application.** It installs with `composer require anthropic-ai/sdk aws/aws-sdk-php` and constructs `new Anthropic\Aws\Client()`. Passing values directly would look like `new Anthropic\Aws\Client(awsRegion: '...', workspaceId: '...')`.

**Rust worker.** AWS support is a crate feature, added by `cargo add anthropic --features aws`. The constructor `anthropic::platforms::aws::Client::from_env()?` suits this design.

**Shell scripts.** The `ant` CLI has no client object. The two variables alone direct its commands to Claude Platform on AWS, except for `ant beta:worker`.

**Risk.** An unset workspace ID goes unreported in `ant`, as the CLI does not throw. The setup checklist for each new machine therefore ends with:

```bash
ant auth status
```